**Are the brands and products in the commerce-agents demos real? I'd like to know before I add sample data.**

They are invented. The CLAUDE.md of anthropics/commerce-agents states that no real company, brand, product or person appears: the only company is the fictional ACME and its lines, and every brand, prompt, schema and figure was invented for the repository. It allows two exceptions. The first is deployment and integration targets, which covers the README's "MCP connectors" section along with platform and SDK names in `docs/deployment.md`, the README's deploying section and the platform tests. The second is CC0 category photos, listed in the `IMAGE-CREDITS.md` beside them. For borderline cases the instruction is: "When in doubt, redesign rather than rename."